WIMSE Headless JWT Authentication and Client ID Metadata are the two documents that SEP-1046, a Model Context Protocol (MCP) proposal created on 2025-07-23, named as candidates for future JWT Assertion profiles in the OAuth client credentials flow. WIMSE Headless JWT Authentication was cited for specifying the JWT contents, and Client ID Metadata for specifying the JWKS URI used to validate the JWT. SEP-1046 intentionally left extensibility for these profiles instead of defining them. As a Final historical record, it does not show later protocol changes.